Asking an agent to wait for your go-ahead before launching many background agents is a request, not a gate, in Claude Managed Agents (beta). You can write, "Before you start a run, describe its phases and how many agents each one runs. Then wait for my go-ahead." The platform has no approval step to back that up, and the agent itself determines when to begin. This applies to every workflow run started through dynamic workflows, the `workflows` setting of a `multiagent_20261001` block (unavailable on Amazon Bedrock).